Priya organises pottery workshops and is preparing a new programme for the studio. She needs to set up a new run of classes, look over the ones already on sale, and remove one that she cancelled. Her tickets are sold through Ticket Tailor.

The Ticket Tailor plugin in the Claude marketplace lists tools for events and for event series. For an event, the listed tool is `event_by_id_get`. For event series, the list includes four tools:

- `event_series_create`
- `event_series_get`
- `event_series_by_id_get`
- `event_series_delete`

Going by their names, these line up with Priya's three jobs: `event_series_create` for the new run, `event_series_get` or `event_series_by_id_get` for looking over what exists, and `event_series_delete` for the cancelled one. The plugin's tools interact with a Ticket Tailor box office account, which is where her workshops are kept.